Tomás handles IT for a small apparel wholesaler with a Shopify store. The sales manager wants to add a Claude plugin for managing reps and their pay, and Tomás keeps an inventory of the tools the company uses. For his entry he needs to know what comes with the plugin and which address it talks to.

The Claude marketplace page for Velocity for Shopify gives this under "What's included". It shows one item, a connector named Velocity, which connects to `api.velocity.shop`. Tomás records the connector name and that address. For the purpose column, he notes what the listing says the plugin does: it manages sales reps, teams, customer ownership and commissions in Velocity, a Shopify app for B2B brands that sell through sales reps. The manager can then add the plugin from the same page with "Add to Claude".